Whether Anthropic has checked a Claude plugin depends on where the plugin came from. One that you uploaded yourself, or added from a marketplace URL, falls outside Anthropic's checks, so it should come from a source you trust. That matters because a plugin's skills and commands are instructions Claude follows, and some parts run code. A submitted plugin that Anthropic checked before listing, with automated validation and a security scan for each version, is one found in Anthropic's directory.